**`--worktree` sessions: start-up warning about hooks**

A Claude Code `--worktree` session can be unable to run the hooks defined in a `.claude/settings.json` that is git-ignored or untracked. Claude Code 2.1.361, released on January 6, 2027, added a warning for that case. The warning appears at start-up, so you learn about the hooks as the session begins.